Among the groups that `allow_package_managers: true` opens for a Claude Managed Agents (beta) cloud sandbox on `limited` networking are containers, Ubuntu apt and Java.

- Containers: `registry-1.docker.io`, `auth.docker.io`, `production.cloudflare.docker.com`, `download.docker.com`, `ghcr.io`
- Ubuntu (apt): `archive.ubuntu.com`, `security.ubuntu.com`, `ppa.launchpad.net`
- Java: `repo1.maven.org`, `repo.maven.apache.org`, `services.gradle.org`, `plugins.gradle.org`, `plugins-artifacts.gradle.org`

The list is Anthropic's to maintain and may change. The sandbox can send uploads to these hosts as well as download from them, so a prompt injection in untrusted input could use them to move files out.